A bike-share operator's agent runs a script that reports every dock's status, again and again, all afternoon. Each report is small, so the developer assumes no cap will ever matter. Later the reports also stall for stretches.

Two rules of Claude Managed Agents with async tools (beta, header `managed-agents-2026-04-01`) apply. A script is the code from which the agent makes tool calls, and the limits on its output and on its calls' results count over the script's whole life. Hundreds of small reports add up against the same limit.

The stalls can come from the server, which may pause scripts while the agent has a lot of unread output. Have the script output only the docks that are empty or full, and keep each call's result small.